A model ID works in a request to Claude in Microsoft Foundry when the deployment kept its default name, because defaults match model IDs: Claude Haiku 5.5 deploys as `claude-haiku-5-5`. The Foundry portal also lets you create deployments under other names for separate versions, rate limits or configurations. For one called `my-claude-deployment`, the request carries `model="my-claude-deployment"`. In every case, the value that belongs in the request is the deployment name.